**Q: Any claude.ai org, any administrator? Trying to work out whether Inference hooks are even an option for us.**

Two conditions have to hold. First, the organization must be a Claude Enterprise organization, because Inference hooks, which hold prompts and tool calls for an allow or deny verdict from your own AI security server, aren't offered to any other kind.

Second, the person doing the configuration needs the `organization:manage` permission in claude.ai. Just two roles carry it: **Owner** and **Primary owner**. Despite its name, the **Admin** role does not include `organization:manage`, so an Admin can't set the feature up. If everyone on your project is an Admin, the configuration has to be done by someone with one of the two owner roles.